**I've finished trying the Agent SDK Kubernetes example from claude-cookbooks on my laptop. How do I clean everything up?**

Run the teardown script from the example's `kubernetes/` directory:

```bash
./teardown.sh        # kind delete cluster + remove certs/
```

The script does two things. It deletes the local kind cluster with `kind delete cluster`, which is the cluster used by the local end-to-end run in `kind-quickstart.sh`. It also removes the `certs/` directory, which holds the TLS files for the egress proxy, the component that relays agent traffic to Anthropic's API. The deployment steps read `ca.crt`, `proxy.crt` and `proxy.key` from that directory, so those files go away with it.